A termination memo, handbook draft or investigation summary from Anthropic's employment-legal plugin carries one of two headers. Documents produced for non-lawyers are marked "research notes, review with counsel", while those produced for lawyers get the privilege header. Which one appears traces back to setup: the answer to "Who's using this?" in the cold-start-interview skill, part of the claude-for-legal GitHub repository, feeds the work-product header on all of these outputs.